**Repair prompts compared with drawing faults in openpyxl files**

Anthropic's xlsx skill warns Claude about two different outcomes when a workbook written with openpyxl reaches Excel. Some mistakes may lead Excel to offer to repair the file. Others may cause it to draw a chart badly.

| Mistake | What may happen in Excel |
|---|---|
| Too few arguments, such as `=ROUND(A1)` | Repair offer |
| Unclosed quote in a number format, such as `'0.00 "USD'` | Repair offer |
| Defined name starting with `=` | Repair offer |
| Duplicate or empty table headers | Repair offer |
| `DateAxis` chart without `chart.y_axis.crossAx = 500` | Repair offer |
| No `chart.roundedCorners = False` | Rounded frame |
| No `.overlay = False` on `chart.legend` or on a title given (`chart.title`, `chart.x_axis.title` and so on) | Legend or title drawn over the plot |
| No `chart.x_axis.delete = False` and `chart.y_axis.delete = False` | No axes drawn |

The first row slips past the skill's recalculation check, which runs formulas through LibreOffice. That check reports a missing `)` as `unbalanced brackets`, but LibreOffice returns a value for a call with too few arguments, so nothing is reported.

For the number format, the defined name and the table headers, the skill's position is that nothing mends a malformed workbook. Each of these is saved exactly as written.

The corner and overlay settings belong on every new chart. The two `delete` settings apply only to charts that have axes, which leaves out pie and doughnut charts.